An on-call assistant for a web hosting company lists directories and reads log files during outages. Its system prompt has a one-line request to call tools together, but the engineers still see too many reads happen in sequence on their Claude 4 or later model.

When the default isn't sufficient, the recommended step on the Claude API is a stronger system prompt for parallel tool use, meaning several tool calls in one response:

```text
<use_parallel_tool_calls>
For maximum efficiency, whenever you perform multiple independent operations, invoke all relevant tools simultaneously rather than sequentially. Prioritize calling tools in parallel whenever possible. For example, when reading 3 files, run 3 tool calls in parallel to read all 3 files into context at the same time. When running multiple read-only commands like `ls` or `list_dir`, always run all of the commands in parallel. Err on the side of maximizing parallel tool calls rather than running too many tools sequentially.
</use_parallel_tool_calls>
```

Beyond the general instruction, this version sets parallel calls as the priority and gives two concrete cases, file reads and read-only commands, that match the assistant's work.